Between 1 hour and 90 days: those are the bounds on an expiry for a file in the Claude Files API. Expressed in the unit the API uses, the floor is 3,600 seconds and the ceiling is 7,776,000 seconds, with whole numbers only. Java code passes the number, for example `86400L`, to `expiresInSeconds` in the Claude Java SDK (2.56.0 or later for header-free calls). An expiry of any length is still no guarantee of deletion.

```java
FileUploadParams shortest = FileUploadParams.builder()
    .file(Paths.get("/path/to/doc.pdf"))
    .expiresInSeconds(3600L)
    .build();

FileUploadParams longest = FileUploadParams.builder()
    .file(Paths.get("/path/to/doc.pdf"))
    .expiresInSeconds(7776000L)
    .build();
```